**No rule applies to "src/app.go"** is an example of the title that the Claude Approvals check carries when it fails for lack of an applying rule. It occurs under an enforced policy when rules do cover a changed file, but the `if` condition is false in every one of them, and the file isn't protected. A protected file is one that controls how pull requests are reviewed, such as the policy file `.claude/approvals.yml` itself.